# What each way of running Claude's tool-calling code costs you

Programmatic tool calling means that Claude writes code which calls your tools. Something has to run that code, and the three options place the work and the risk differently.

| Option | You gain | You take on |
| --- | --- | --- |
| Anthropic-managed execution | A feature enabled with a tool definition | No infrastructure |
| Self-managed sandboxed execution | Safety on your own infrastructure and full control of the execution environment | A complex build, ongoing maintenance, infrastructure and inter-process communication |
| Client-side direct execution | Minimal re-architecting and full control of environment and instructions | Untrusted code running outside a sandbox, and tool calls that can carry code injection |

**Start with the managed row.** If you are on a supported platform and model and have no need to operate an execution environment, use Anthropic-managed execution. It is available through the Messages API on the Claude API, Claude Platform on AWS, Claude Models on Google Cloud (Anthropic managed) and Microsoft Foundry (hosted on Anthropic), with the code execution tool at `code_execution_20260120` or later. The model list varies by platform, and Managed Agents does not offer the feature.

**Move to the self-managed row** when security is critical and the managed solution doesn't meet your requirements. Claude's code then runs in a container that you restrict, for example by blocking network egress. Budget for one more component: tools that need external resources require a protocol for running those calls outside the sandbox.

**Pick the client-side row** only when three things hold together. Your application can safely run arbitrary code, you want the smallest implementation, and Anthropic's managed offering doesn't fit your needs.